**We queue refused Claude requests and a worker retries them later, sometimes under a different workspace. Will the fallback credit tokens survive that?**

Only if the worker is quick and stays in the same place. A token from the fallback credit beta has three limits:

- **Lifetime:** 5 minutes from the refusal. After that you get a 400 error or the reason `expired`.
- **Scope:** the organization and workspace that got the refusal. Outside it you get a 400 error, or `wrong_organization` or `wrong_workspace`.
- **Uses:** any number within the lifetime, but just 1 for a token from a message thread. At that limit you get a 400 error or `expired`.

On Amazon Bedrock and Claude Models on Google Cloud (Google managed), which have no workspaces, the token is bound to your caller identity.